Mei, a site reliability engineer, searches her team's storage for copies of one Workspace's transcripts and finds nothing, although another Workspace has them. She queries the `anthropic_beta_workspaces` data source in the public-beta Anthropic Terraform provider, with `efs-2026-10-01` in `betas`, and compares `inference_data_privacy.transcripts_storage` for both.

The Workspace with copies shows `external`. That sends copies of its transcripts and its cases, which are Anthropic's safety findings about those transcripts, to the External Storage that `external_storage_id` names. The other shows `internal`, meaning no External Storage, so no copies are made. The word has a different effect under the sibling `safeguards_storage` attribute, where `internal` data goes to Anthropic's storage or a cloud provider's. Mei also keeps in mind that a recent change to the setting may not have taken effect yet.